A developer inherits a real-estate listing generator with dozens of Claude API calls to Claude Sonnet 4.6, many carrying fixed reasoning allowances. He wants to learn what removing them would break before touching anything, and he would prefer to avoid editing each call by hand.

Those allowances are extended thinking (`budget_tokens`), deprecated on Claude Sonnet 4.6 in favor of adaptive thinking, where `output_config.effort` sets the depth. Claude can help through the `/claude-api` command. One prompt checks what would break and tells Claude to leave the code untouched:

```text
/claude-api check what moving off extended thinking changes in this project, as https://platform.claude.com/docs/en/build-with-claude/extended-thinking/migration describes. Don't edit code.
```

A second prompt migrates the existing project:

```text
/claude-api migrate from extended thinking to adaptive thinking in this project, as https://platform.claude.com/docs/en/build-with-claude/extended-thinking/migration describes
```

He runs the check first, reads the findings, and then issues the migration prompt.